**Added a domain to the allowlist. Cowork still can't reach it in my open task. Why?**

Your open conversation is still using the old settings. On Claude Team and Enterprise plans with separate Chat and Cowork options, Cowork applies network settings at the moment a new session is created. Anything changed in the middle of an active conversation, whether a different network access mode or extra domains on the allowlist, has no effect on that session. Start a new conversation and the updated settings will apply. The network access settings themselves live in **Organization settings > Capabilities** under **Code execution**.